**Can stray OS files really get a plugin rejected?**

*I noticed a `.DS_Store` in my plugin folder. Harmless clutter, right? I wasn't going to bother deleting it.*

Delete it. Validation for Anthropic's directory blocks a plugin that contains any of four system entries: `.DS_Store`, `Thumbs.db`, `desktop.ini`, or `__MACOSX`.

Before you push to GitHub, do two things. First, remove every one of these entries from the plugin folder. Second, add them to `.gitignore` so they stay out of your commits:

```text
.DS_Store
Thumbs.db
desktop.ini
__MACOSX
```

Clean up before you run `git add .`, since that command stages the folder's contents for the commit that goes to the repository the directory reads.